**Choosing between a direct alert and an AI check**

A request like "notify me about ALL emails from X" depends only on who sent the mail. For such purely identity-based triggers, and only those, Anthropic's email-agent demo allows a short listener flow of sender filter, notify, then optionally star or label; this is the Simple Notification pattern, meant for sparing use. Most listeners should instead filter by sender or type, ask an AI agent to classify, act on its answer, and notify if important. The listener-creator skill in the claude-agent-sdk-demos repository names that flow AI-Powered and marks it preferred.